**Someone told me the Enterprise Frontier Safeguards features trickle in over several days after approval. Should I warn the customers we marked?**

Expect seconds, sometimes minutes. For a customer that your platform marked for Enterprise Frontier Safeguards (EFS) on Claude Platform, all four features usually become `active` within seconds of Anthropic's approval, although it can take a few minutes. The four are `data_retention_exemption`, `cmek`, `storage`, and `human_review_exemption`, found under `programs.efs.features` on the customer's user profile.

That timing runs from the approval, not from the moment you mark the customer, which moves the status to `pending`. If a feature isn't `active` just after approval, retrieve the profile again with `GET /v1/user_profiles/{id}` a little later and read each feature's `status`.